An accountant opens the new tool on Monday, stares at it, cannot think what to ask, and shuts it again. Anthropic's guide "Deploying Claude across your organization" calls this the cold-start problem for Claude Cowork: someone who doesn't know what to do closes it, while someone who types `/morning-briefing` and gets something useful in ninety seconds comes back tomorrow. The guide's remedy for Month 1 of a rollout is to have champions, the early adopters leading the pilot, use pre-configured plugins so that they get value in their very first session. Anthropic's open-source plugin library covers sales, legal, finance, marketing, product, HR and more, so the accountant could begin with what it offers for finance.